**Q: I assume the duplicate check in clean-data-xls only catches rows that match exactly?**

That assumption is mistaken. The clean-data-xls skill, in the financial-analysis plugin of Anthropic's anthropics/financial-services repository, tells Claude to look for exact-duplicate rows and also for near-duplicates, meaning rows with case or whitespace differences. Two related checks sit beside it in the detection step. One is for blanks, defined as empty cells in columns that are otherwise populated. The other is for mixed types, and the skill's example is a column that is 98% numbers but has 3 text entries. Removing duplicates and filling blanks are destructive operations, so Claude is told to confirm with the user first.